**Q: If a participant asks to enable Zoom's Smart Summary, I assume the host approves by calling `Approve()` on the handler?**

No, the method for an enable request is `ContinueApprove()`. In the Zoom Meeting SDK for Windows, the host or cohost receives `onSmartSummaryEnableRequestReceived` when another user asks to enable Smart Summary. The callback passes an `IMeetingApproveEnableSmartSummaryHandler*`, which gives the requester's ID through `GetSenderUserID()`. In the Zoom plugin's example (Anthropic's knowledge-work-plugins repository), `Approve()` appears on a different handler, `IMeetingApproveStartSmartSummaryHandler`, which answers requests to start the summary.

```cpp
void onSmartSummaryEnableRequestReceived(
    IMeetingApproveEnableSmartSummaryHandler* handler) override 
{
    if (handler) {
        unsigned int requesterId = handler->GetSenderUserID();
        handler->ContinueApprove();
    }
}
```